**Running a skill yourself or letting Claude choose**

When you want a particular skill to run in a Claude Agent SDK session without waiting for Claude to pick it, put `/<name>` in the prompt; this direct dispatch is called user invocation. When you leave the choice to Claude, it looks at the context and autonomously decides whether a skill fits, which is called model invocation. These are the two ways an Agent Skill gets invoked.